**`usageReport.list` and `costReport.list` (Anthropic TypeScript SDK, beta)**

`client.beta.organization.analytics.usageReport.list({ ...params })` and `client.beta.organization.analytics.costReport.list({ ...params })` are the time-bucket analytics reports of the Anthropic TypeScript SDK, both in beta. The first sends GET /v1/organizations/analytics/usage_report and returns `BetaAnalyticsUsageReportTimeBucketsReportPageCursor`. The second sends GET /v1/organizations/analytics/cost_report and returns `BetaAnalyticsCostReportTimeBucketsReportPageCursor`. Each takes one object of request parameters.

```ts
client.beta.organization.analytics.usageReport.list({ ...params })
// -> BetaAnalyticsUsageReportTimeBucketsReportPageCursor
client.beta.organization.analytics.costReport.list({ ...params })
// -> BetaAnalyticsCostReportTimeBucketsReportPageCursor
```